**Did anyone open the shared conversation?**

Olu, a communications manager at a museum, shared a Claude conversation with volunteers and wonders whether it gets read. He assumes that only signed-in readers could be counted.

The organization's administrator checks the Compliance API activity feed for `claude_chat_snapshot_viewed`, which is recorded when a user views a chat snapshot. It covers authenticated views and public, unauthenticated views alike.

```
GET /v1/compliance/activities?activity_types[]=claude_chat_snapshot_viewed
```

To tally views, the administrator groups results by `claude_chat_snapshot_id`, which every one of these activities carries. Grouping by conversation would be unreliable: `claude_chat_id` is optional on this activity and may be null, so some views might not name the conversation.